A logistics software company has a Python admin script that looks up which buckets a freight customer has registered. The team is porting it to a Go service and a C# desktop tool, and the filter name copied from Python doesn't match in either.

The lookup is the Claude Admin API's External Storage list, `GET /v1/organizations/external_storage`, which returns customer-held buckets for Enterprise Frontier Safeguards (EFS). Over HTTP its filter is `user_profile_ids[]`, holding up to 10 user profile IDs. Each SDK spells it in its own way:

| SDK or tool | Filter name |
|---|---|
| Python, TypeScript, Ruby | `user_profile_ids` |
| C# | `UserProfileIds` |
| Go | `UserProfileIDs` |
| Java | `.addUserProfileId()` |
| PHP | `userProfileIDs` |
| Rust | `.user_profile_ids()` |
| CLI | `--user-profile-id` |

The two ports differ by one letter's case: the Go service uses `UserProfileIDs`, and the C# tool uses `UserProfileIds`.